**Q: How do I actually connect my Claude Console organization to an app for linked billing?**

You need the Admin or Billing role, and the app must offer linked billing, which is in beta.

1. In the app, click the button to link your Claude organization.
2. Sign in to Claude and pick the organization if you have several.
3. Read how billing works, then set a monthly spend limit or select "Continue without a limit." An app still in testing requires a limit of $50 or less.
4. Review the approval screen, which names the app and asks permission to bill your organization, under its existing billing terms, for the app's Claude requests.
5. Select "Link and authorize" to return to the app.

Admin and Billing members usually get a confirmation email.